**Worked example: from a stuck concept to a hiring decision with Claude Opus 5.5**

A hiring manager keeps hearing "you're ignoring the base rate" and cannot follow the argument. He opens a conversation with Claude Opus 5.5 by naming the concept that blocks him, Bayesian reasoning, and what he already understands: odds, and conditional probability in the abstract. That description is what Claude builds its explanation from.

In the same message he lists everything he wants: his reasoning checked along the way, an interactive lesson, a concept map, and a workbook auditing which signals in his hiring pipeline predict success. He attaches the pipeline export. He writes these requirements one time and adds no reminders later, because Opus 5.5 keeps following them precisely through the diagnostic, the building of the artifacts and whatever he asks afterward.

Claude poses a scenario with a disease affecting 1 in 1,000 people and a 99% accurate test. The manager guesses that a positive result means about a 99% chance of illness. Claude shows that the answer is about 9%, since roughly 11 people test positive and only 1 is sick.

The workbook's signal audit tab then reports that the technical assessment moves success from 8% to 34%, while the culture fit score barely moves it. He is tempted to drop culture fit immediately. First he verifies the audit, recounting the success rate behind his strongest signal from the raw rows of the export. His count matches, so he can rely on the rest of the tab. A mismatch would have meant telling Claude which number was off so that it could rebuild the calculation with its work shown.